Different Zoom API questions map to different linked files. Meeting CRUD, types and settings are in `references/meetings.md`, while user provisioning and management are in `references/users.md`. Cloud recording access and download are handled by `references/recordings.md`, and the Scribe endpoint inventory sits in `references/ai-services.md`. For GraphQL, an alternative query API in beta, the file is `examples/graphql-queries.md`. These links make up the reference list of `build-zoom-rest-api-app`, a skill in the Zoom plugin of Anthropic's knowledge-work-plugins repository.